**Worktree sessions from the desktop app and repository plugins**

A worktree session started from the desktop app can change which copy of a repository plugin Claude Code uses. In such a session, the plugin may load from the `.claude/skills/` directory of the main checkout instead of the `.claude/skills/` directory of the worktree. This is one of the causes to check when a plugin in your repository's `.claude/skills/` doesn't load.